**Q: I'm building my first Claude Code plugin and want it to include a subagent. Has Anthropic published anything that explains how to write one?**

Yes. Anthropic's GitHub repository anthropics/claude-plugins-official contains the plugin-dev toolkit, and one of its seven skills is agent-development, at version 0.1.0. It gives guidance on agent structure, system prompts, triggering conditions and best practices for agents in Claude Code plugins. An agent here is an autonomous subprocess that handles a complex, multi-step task independently.

The skill's own description lists requests that are meant to trigger it, including "create an agent", "write a subagent", "agent frontmatter", "agent tools" and "agent colors". Its file is `plugins/plugin-dev/skills/agent-development/SKILL.md`.